**Q: I run Claude Code unattended, and a subagent that hits a usage limit just sleeps until the limit resets. Can I make it stop waiting?**

For some usage limits, yes. Claude Code 2.1.336 added this environment variable:

```
CLAUDE_CODE_RETRY_WATCHDOG_MAX_SUBAGENT_MODEL_LIMIT_WAIT_MS
```

It lets unattended retry mode end a subagent's wait at a usage limit instead of sleeping until that limit resets. Two conditions are worth noting. The variable is for unattended retry mode and for a subagent's wait, and the Claude Code changelog says it works "at some usage limits", so it does not cover every limit a subagent might reach.